A university lab manager is choosing a Claude model for her group's research coding. She notices that Claude Fable 5.2 comes with data-handling rules that some other Claude models lack, and she wants to know what sets it apart.

Claude Fable 5.2 is a Covered Model. Anthropic applies this designation to Claude models whose capabilities warrant additional safeguards or other treatment. The designation concerns models whose capabilities are a substantial step up from prior generations, in areas such as software engineering, agentic workflows, scientific reasoning, or cybersecurity, and that create elevated risk if misused.

The rules she noticed are the data handling, privacy, and access policies that Anthropic attaches to this designation. She should read those Covered Model policies before the lab adopts Claude Fable 5.2, because they apply to the model on every surface where it is offered.